**Optional fields of `BetaComputerScrollInput`**

`BetaComputerScrollInput` in the Claude beta Messages API has two fields that can be left out or set to null. `coordinate` is an array of exactly two numbers: x pixels from the left edge, then y pixels from the top edge. `text` is a string naming a key combination to hold down during the scroll, for example "ctrl", "shift" or "ctrl+shift". An input for the computer toolset's `scroll` action using both:

```json
{"scroll_amount": 3, "scroll_direction": "up", "coordinate": [640, 360], "text": "ctrl"}
```